**How do I make a new environment and see the ones I already have in the Claude platform's beta Environments API?**

Both operations share the path `/v1/environments`, and the HTTP method decides which one runs. Sending `POST /v1/environments` creates a new environment with the configuration you specify. Sending `GET /v1/environments` lists environments, and that listing supports pagination, so the results can be read a page at a time.

```
POST /v1/environments    # Create Environment
GET  /v1/environments    # List Environments (paginated)
```

In the API reference these two endpoints are called Create Environment and List Environments.